**What resets the running cost totals mid-call?**

*Streaming input, Claude Agent SDK. `total_cost_usd` dropped partway through one `query()` call. Cause?*

Your app most likely sent `/clear`, `/reset`, or `/new`. In streaming input mode, where one `query()` call carries multiple user turns, those three commands are the only things inside the call that restart the running totals in `total_cost_usd` and `modelUsage` (`model_usage` in Python). The result emitted for the `/clear` turn covers just what has run since the reset, and it arrives with a new `session_id`. Results after that continue counting upward from the reset point. Separately, the final result of a session crash may carry `total_cost_usd` zeroed, so rule that out if you sent none of these commands.